The `list` and `set` subcommands of `ant profile` cover inspection and editing of profiles, the saved Claude API logins of the Anthropic CLI (`ant`). `list` shows the profiles. `set` changes config keys, among them `workspace_id`, `base_url` and `organization_id`, and needs a profile that already exists, because it never creates one. Creation belongs to `ant auth login --profile <name>`.

```sh
ant profile list
ant profile set workspace_id wrkspc_01... --profile <name>
```